The platform lead at a music-lesson scheduling startup attached an AWS managed policy to a role and assumed it would let teammates ask for more Claude capacity. A custom statement also allows `Create*` on `arn:aws:aws-external-anthropic:us-west-2:123456789012:workspace/wrkspc_01AbCdEf23GhIj`. The request form still doesn't work.

On Claude Platform on AWS, rate limit increase requests need `aws-external-anthropic:ListAccountRateLimitIncreaseRequests` and `aws-external-anthropic:CreateAccountRateLimitIncreaseRequest`. The `AnthropicFullAccess` managed policy grants both. A statement limited to workspace ARNs grants neither, even when it uses a `List*` or `Create*` wildcard, which rules out the custom statement above.

For any policy other than `AnthropicFullAccess`, including the other AWS managed policies, he has to open the policy document and confirm that each action is allowed by a statement with `"Resource": "*"`. If not, he adds one or uses `AnthropicFullAccess`.